**Q: Anthropic sent our org a flagged case to look at. We've decided what happened. How do we report that through the API, and can we change our minds later?**

Send your conclusion with the Respond to Review Case endpoint of the Claude API, which is part of the beta compliance API:

`POST /v1/compliance/review/cases/{case_id}/respond`

Put the case's ID in the path and your conclusion in the request body. You cannot revise it afterward. A response closes the compliance review case, and a closed case can't be reopened. Finish your review before making the call, because only the first response counts.